On busy afternoons, Sam, a mobile developer, sends a prompt in Claude Code and nothing happens for a long while. Sometimes the reply finally starts, and sometimes it fails with a 502. His company routes requests through Claude apps gateway.

One explanation is the gateway's concurrent upstream request limit, which is 256 per replica (one running copy of the gateway) by default. A request that arrives while a replica is at the limit waits inside the gateway for a free slot, so the response is slow to start or appears to hang.

On a `provider: anthropic` upstream, a request that waits longer than `timeouts.upstream_ttfb_ms` gives up on that upstream. It fails with a 502 when no later upstream serves it. Sam can ask his administrator to look for `client requests are open` warnings in the gateway's log.